**Prompt suggestions default state in Claude Code**

Prompt suggestions are Claude Code's proposals for your next prompt, based on the conversation history. In interactive mode, two kinds of session start with them off by default. The first is a session that doesn't fetch feature flags, for example one on a third-party provider or one going through a Claude apps gateway. The second is the first session after an install or upgrade, when the flags haven't arrived yet. In both cases Claude Code also hides the **Prompt suggestions** toggle in `/config`.